**Q: Can a hook show the user a message, or stop the turn altogether? I copied `continue: false` from a TypeScript sample into Python and I'm unsure about it.**

Both are possible through top-level fields of the object that a Claude Agent SDK hook callback returns. `systemMessage` shows the user a message. Setting `continue` to `false` ends the current turn, and in Python that field is spelled `continue_`, so the TypeScript name needs changing:

```python
async def halt(input_data, tool_use_id, context):
    return {"systemMessage": "Stopping this turn.", "continue_": False}
```

The TypeScript equivalent returns `{ systemMessage: "Stopping this turn.", continue: false }`. These fields sit outside `hookSpecificOutput` and are accepted on every event. Acceptance doesn't guarantee the effect, though: some events discard them or deliver them elsewhere.